# Help desk Q&A: connector prompts in Claude Desktop on 3P

**Claude read my Google Calendar without asking. Is that expected?**

It is expected in Claude Desktop 20.3155.0 or later. In the Claude tab's tasks, chats, and scheduled tasks, Claude uses a tool without asking if the tool's server marks it as read-only, your administrator has given it no entry in `toolPolicy` (the per-tool approval settings of a managed MCP server), and the server is one that Claude Desktop recognizes.

**Which servers are those?**

Google's own Gmail, Calendar, Docs, Drive, Sheets, and Slides servers count. So do the Microsoft 365 local connector and the remote connector at `microsoft365.mcp.claude.com`, along with certain Microsoft 365 servers that an organization hosts (20.12914.0 or later). The servers that Slack, Notion, monday.com, Linear, Intercom, HubSpot, Figma, Canva, Box, Atlassian, and Asana run themselves are included too. For Descript and Granola, only some read-only tools skip the prompt.

**Why does a tool on another server prompt me when it has no policy either?**

A call to a tool with no policy entry is yours to decide. Outside Auto mode, in which a safety classifier reviews calls, and bypass permissions mode (**Skip all approvals**), you see a prompt. You can approve the single call, or approve for the rest of the task when the tool can modify data. You can also grant a standing approval.

**Why is the standing approval missing from my prompt?**

One cause is that your administrator set `mcpPersistentAlwaysAllowEnabled` to `false`, which removes that choice.

**Does anything else behave differently?**

The built-in web search runs without a prompt in the Claude tab when that key isn't `false`, and built-in connectors apply default policies to some of their tools.